`client.Organization.Plugins.Shares.List` is the Anthropic Go SDK method that lists the shares of an organization plugin. Besides the context, it takes the plugin ID as a string and a query of type `anthropic.OrganizationPluginShareListParams`. The method issues GET /v1/organizations/plugins/{plugin_id}/shares, and it returns a `*pagination.PageCursor[anthropic.PluginShare]` together with an error value.

```go
client.Organization.Plugins.Shares.List(ctx context.Context, pluginID string, query anthropic.OrganizationPluginShareListParams) (*pagination.PageCursor[anthropic.PluginShare], error)
```